# How to support Agent Skills with only a file-read tool

If your agent's model already has a file-reading tool, it can activate Agent Skills with no special infrastructure. These steps assume that you have already discovered and parsed each skill's `SKILL.md` file.

**1. Build the catalog.** The catalog is the list that tells the model which skills exist. For each skill, write out `name`, `description` and `location` (the path to `SKILL.md`) as XML, JSON or a bulleted list. Include `location`, since it is the path that the model will read.

**2. Put it in the system prompt.** Add the catalog as a labeled section with brief usage instructions ahead of it. Of the two common placements this is the simpler and more broadly compatible one, and it works with any model that has access to a file-reading tool.

**3. Write the instructions for file reads.**

```
The following skills provide specialized instructions for specific tasks.
When a task matches a skill's description, use your file-read tool to load
the SKILL.md at the listed location before proceeding.
When a skill references relative paths, resolve them against the skill's
directory (the parent of SKILL.md) and use absolute paths in tool calls.
```

Keep this block short. Its purpose is to say that skills exist and how and when to load them. Detailed guidance arrives with the skill's own content after loading.

**4. Let the model read.** For a matching task, the model calls its ordinary file-read tool on the listed path and receives the `SKILL.md` content as a tool result.